When HR data is queried from a Claude conversation, one question is who gets to see which records. For the Shapes plugin, the answer in its Claude Marketplace listing is that each person sees only the data they were already allowed to see. The listing attributes this to existing Shapes permissions, which it says apply in every conversation that uses the Shapes MCP connection.